# AI Diligence Statements: What They Are and Why They Are Written

An AI diligence statement is an open acknowledgment of the part that AI played in a piece of work, joined to the author's commitment to take responsibility for the final output. The closest analogy is the methods section of a research paper. Applied to a collaboration with an AI tool such as Claude, the statement answers three questions:

- What did the AI do?
- What did the person do?
- How was the result verified?

The practice relates to Diligence, which is part of the 4D framework for AI Fluency. Anthropic's course "AI Fluency: Framework and foundations" has a video on why diligence is important.

## The professional context

Using AI at work is becoming common, while the norms for disclosing that use are still taking shape. In many fields, however, openness about AI involvement is increasingly expected or required. This holds especially in regulated industries such as life sciences, finance, and education.

## What a good statement accomplishes

A well-written statement serves four purposes at the same time.

1. **Trust.** Readers see that the author is thoughtful about how AI is used.
2. **Professional judgment.** Documenting the verification process shows the author's judgment at work.
3. **Protection.** The author has a clear record of their own role in the final output.
4. **Organizational learning.** Once AI use is visible, teams can develop shared standards for it.

An analyst who used Claude to summarize competitor press releases, for example, can close the report with a statement that says what Claude summarized and how the summaries were checked against the originals.